A missing **Permission mode** control in Claude's message box is expected in one case: the box shows **Chat** and **Cowork**, and the conversation was started in **Chat**. What Claude may do with Microsoft 365 there is governed by the connector's own per-tool settings. To approve changes such as sending mail in that conversation, set the tools that make changes to **Needs approval** under the Microsoft 365 connector's **Tool permissions**.